A backend developer has watched an automated pipeline fail because a model returned data with one misplaced bracket. She asks whether other teams treat output formatting as a serious selection criterion. The neobank bunq did, according to Anthropic's customer story about it. bunq needed more than a chatbot: it wanted a model that could reason through complex, multi-step investigations and also produce the exact structured outputs its automations depend on. The reason was practical, since a single JSON formatting error could break entire workflows. The challenge, as the story frames it, was finding sophisticated reasoning and absolute precision in the same model. bunq now uses Claude to generate structured outputs such as error-free JSON, which its backend automations rely on.